**I want a few team leads to create their own groups in Claude Enterprise, so I was going to give them Identity & Access "Can manage." That's pretty limited, isn't it?**

It's much broader than it sounds. A custom role with Identity & Access set to "Can manage" can create and edit groups and roles, and that includes the definition of the very role the member holds. It can also turn on Owner access (beta), a permission that gives a custom role all the admin permissions of an Owner.

In practice, anyone holding this permission can expand their own access. You also can't narrow it to group creation, because an area is granted as all of View or all of Manage. Reserve it for trusted security and IT administrators.